Nobody on Kwame's team wants to touch the prompt behind their Claude-powered invoice reader. The last edit fixed one supplier's format, and a week later customers reported trouble with another. The unwritten rule has become "leave it alone."

For a serious Claude application like this one, the recommended way to test a prompt is systematic evaluation through an evaluation pipeline, which is automated testing that scores the prompt. The pipeline returns objective scores showing how well the prompt performs across a wide range of scenarios, not just the one case that prompted an edit. Kwame's team can score the current prompt, make a change, score the new version and compare the two. This data-driven approach lets them iterate confidently and catch issues before they reach production. It takes more work and cost upfront than spot checks do.